**Q: Can a customer ask for more time on a Safety Case after the deadline slips, and do they go straight to Anthropic?**

The request has to come before the deadline, and it comes to you. Under Enterprise Frontier Safeguards (EFS) on Claude Platform, a Safety Case has a 7-day response period. A customer who holds their own bucket and needs extra time tells the platform company, and must do so before those 7 days end.

Mention this when you set them up. Anthropic sends the customer no notification of a Safety Case, so they depend on their own alerts for new files to learn that one has arrived. The answer itself stays with the customer, who writes a response file, since you can't respond for them.